The performance-report skill in Anthropic's Marketing plugin tells Claude to follow a finished marketing report with a question offering four next steps. The prompt reads: "Would you like me to:

- Create a slide-ready summary of these results?
- Draft a stakeholder email with the key takeaways?
- Dive deeper into any specific metric or channel?
- Set up a reporting template you can reuse next period?"